A release manager at a game studio wants to record which revision of the studio's AI agent was live for each build, and when it last changed. He looks for somewhere to set a revision number and finds no such argument.

In the Anthropic Terraform provider (public beta), these values are read-only attributes of the `anthropic_beta_agent` resource, which manages a Claude Managed Agents agent. They can be read but not set in the configuration. There are five:

- `id`: the ID of the resource.
- `created_at`: a timestamp in RFC 3339 format.
- `updated_at`: a timestamp in RFC 3339 format.
- `archived_at`: when the agent was archived, or null if it is not archived.
- `version`: a number for the agent's current version, which starts at 1 and increments when the agent is modified.

For his build log, he reads `version` and `updated_at`.